**New to self-hosting Claude Managed Agents. Is there a separate procedure for creating environment variable credentials here? The hosted guides seem to say I can't use them at all.**

You can use them, and there's no separate procedure: create the credential just as the hosted guide to adding a credential shows. The line saying that self-hosted sandboxes don't support these credentials describes the hosted service. It doesn't apply to a server that you run yourself.

One prerequisite matters. Your server accepts environment variable credentials only with the egress gateway on, and the gateway is off by default. That gateway, `cma-egress`, is a proxy in the release archive that puts the real secret into requests while the sandbox holds only a placeholder. Turn it on first. Expect your server to add its own validation rules too, such as a required `injection_location`.